# Timeline: The Life of a "Single loop plan" Document

`skill/templates/PLAN.md`, in Anthropic's single-agent-loop-kit GitHub repository, is a template for tracking a move from a multi-agent system toward one agent loop. Several of its parts are tied to particular points in the work.

**The header.** It takes the audit date and the repo and commit, or the words "not a git repo".

**By the end of step 0.** Verdicts are agreed with the person. The table they occupy looks like this:

```markdown
| Agent | Verdict | Why, in one sentence | Evidence | Confidence |
```

Under it goes a list of glue (routers, classifiers, planners, context passing) that goes away as subagents fold into the main agent.

**During step 1.** The Evals part is filled in. Each eval is entered with what it measures and what to do with it. The main metric, the gaps noticed, and the chains with no task, as reported by `chain_coverage.py`, are added below.

**Working through the list.** The Worklist gives each change a single line and sorts the lines into three groups. Merges lead, folds follow, and as-tool changes, where a subagent is kept and called as a tool, come last. Traffic decides the order within a group, highest first. When the person departs from that order, the template asks for a note in the worklist.

**As each change is made.** A block is added to Changes.

In file order, the full set of parts is Status, Verdicts, Prompt notes, Evals, Worklist, Changes, Open questions for owners, and "Left as it is, and why".